**Q: In the pitch-deck skill's Mapping Verification Checklist, what separates "completeness" from "accuracy"?**

A: The checklist, which belongs to the Pitch Agent plugin in anthropics/financial-services and is run before formatting, treats them as two categories. Data Completeness asks whether anything is missing: every template placeholder should have mapped source data, all source citations should be recorded for footnotes, and no placeholder [brackets] should remain unmapped. Data Accuracy asks whether the mapped content is right. Figures must match the original source documents exactly, years and time periods must be correctly noted, company names must be spelled correctly, and calculated values (consensus, projections and multiples) must be verified.